**Q: If a developer never signs in to our org on a machine with `allowedAdminConsoleOrgUUIDs`, what credentials does Claude Code use?**

It uses the API credentials on the computer: `ANTHROPIC_API_KEY`, `ANTHROPIC_AUTH_TOKEN`, or `apiKeyHelper`. That holds both for a developer who has never signed in and for one who signed out deliberately by running `claude auth logout`. The exception is a computer whose managed settings also contain `enforceAnthropicSignIn`; there, Claude Code doesn't use those keys in this situation. Don't confuse signing out with a sign-in that has ended, which is handled differently: after a sign-in to your organization ends, Claude Code won't start even when a key is present. The `allowedAdminConsoleOrgUUIDs` setting needs Claude Code 2.1.336 or later.